Olu generates policy files from a template that wraps every value in quotes. After he deploys one, HTML previews in the Claude desktop app's SSH sessions still run scripts, and a warning has been logged.

His template produced the string `"true"` for `disableRemotePreviewScripts`, the managed setting that stops scripts in HTML files opened in SSH or WSL sessions. Only the JSON Boolean `true` takes effect for this key. The desktop app ignores every other value, and one that isn't a Boolean, such as the string `"true"` or the number `1`, also logs a warning.

The fix is to emit the value unquoted in `managed-settings.json`:

```json
{
  "disableRemotePreviewScripts": true
}
```

Olu should also confirm versions, since the key needs Claude Desktop v5.1231.0 or later for the Browser pane and v7.37095.0 or later for the file pane.